Worked examples, supplied several at a time in a prompt (multishot prompting), influence the reasoning that current Claude models write in their thinking blocks, the content blocks that hold the model's reasoning. This applies to Claude 4.6 and later models and Claude Haiku 4.5. When a similar problem arrives, the examples shape how Claude approaches it. Each one has three parts: the problem, the method to apply, and the expected answer.